IP allowlist controls (beta) carry product-specific labels. The Claude Console, used by Claude Platform organizations, has **Add entry** and **Allow admins to access this settings page from any IP address**. On claude.ai, used by Claude Enterprise organizations, the matching controls are **Add IP range** and **Allow owners to access this settings page from any IP address**. What the two share is a toggle called **IP allowlist** and a **Save** button that asks you to confirm.